**`credential_host_restricted` on a domain entry request**

`credential_host_restricted` can appear on a request for a Bundle's domain entry, not only on credential requests. In the Claude Tag API (beta, Claude Enterprise organizations only) it then has status `400` and this message:

```text
match.hosts: a network rule of the organization that this API cannot change blocks requests to a host
```

You tried to allow a host that your organization blocks with an entry the API can't change. Examples include a read-only entry and an entry in a Bundle that the API can't change.